**Dragging from one point to another with the Claude API**

A drag needs a place to begin and a place to end. In the Claude API's beta computer toolset, the click-and-drag action begins at `start_coordinate` and finishes at `coordinate`, so the plain name `coordinate` marks the destination. The object describing this input is `BetaComputerLeftClickDragInput`, and the tool use block that carries it identifies the action as `left_click_drag`.

```
name: "left_click_drag"
input: BetaComputerLeftClickDragInput
```